Tomás maintains his company's identity provider (IdP). A team wants the Claude apps gateway to log in with a certificate, and he needs to know what will arrive at his token endpoint and how to match it to a registered credential.

With `oidc.token_endpoint_auth_method: private_key_jwt` in `gateway.yaml`, the gateway sends no secret. It presents a short-lived JWT signed with the certificate's private key, using RS256. This happens when a developer signs in and each time the gateway refreshes that developer's session.

The detail that matters most to Tomás is how the JWT names its certificate. It carries `x5t` and `x5t#S256` thumbprint headers rather than a `kid`. His IdP must therefore be able to find the registered certificate by thumbprint, so he verifies that ability before approving the plan. The method requires Claude Code v2.1.284 or later on the gateway server.